**If I pick a card at signup for self-serve Claude Enterprise, are we locked into it?**

*I'd like to get started on my company debit card, but accounting may prefer bank transfers later.*

You aren't locked in. A new organization on the self-serve Claude Enterprise plan, the one purchased online, selects its payment method while creating the organization, and the choices are ACH bank transfer, credit card or debit card. After that, you can move between those three at any time in **Organization settings > Billing**. Starting on the debit card and changing to ACH later works. The choice at signup applies to new organizations. One that upgrades from a Team plan starts on credit card instead.